Before every request, a developer building a research assistant opens each report figure in an image editor, cuts out the part he guesses matters, enlarges it and uploads it to Claude. It works, but he has to predict where the answer is hiding.

The Claude Cookbook notebook "Giving Claude a zoom tool for reading fine image detail", published on November 22, 2025, replaces that manual step. It builds a zoom tool in Python, using claude-fable-5, which lets Claude itself ask for a closer look at a region. The tool crops the requested region out of the full-resolution original image and returns it magnified, so that the small detail becomes legible.

He sends the question and the whole figure in one message. When a detail is too small, Claude calls `zoom(x1, y1, x2, y2)` with pixel coordinates, and his code returns the enlarged crop.